**Design note: adding Claude Academy courses to a company learning platform**

*Goal.* Employees should find Anthropic's Claude Academy courses from our learning platform, and their completions should show in Academy's Org reports, the report that lists our members' enrollments, status and dates.

*Rejected: hosting the courses ourselves.* Anthropic doesn't offer content licensing for Claude Academy and doesn't provide courses for companies to host internally.

*Rejected: co-producing a course with Anthropic.* Anthropic isn't taking on content partnerships right now because of the number of requests.

*Chosen: links.* Organizations are welcome to link to Claude Academy courses from their own site or learning platform, so each catalog entry will be a link to a course on academy.claude.com.

*Consequence for reporting.* Org reports covers current members, for the courses that count toward our organization. Attribution is set when a course is first added to a learner's Academy history, through enrolling on Academy or importing history from the old Skilljar course site, whichever happened first. The course counts toward the organization the learner was signed in with at that moment, unless they later move it. Every catalog entry will therefore tell employees to sign in with their work Claude account before they enroll.

*Consequence for seats.* The "Claude in Academy" setting, which lets members ask Claude questions and use the diagram and quiz lesson tools, doesn't add or consume seats. Members do need an existing seat in our organization to use those features, so the catalog text will describe them as available to seat holders.